**Q: What permissions should I request before applying for Enterprise Frontier Safeguards? We might go through AWS or through Google Cloud.**

It depends on the platform. To apply for Enterprise Frontier Safeguards (EFS, in beta):

- **Claude Platform on AWS:** you need the Admin role in the Claude Console. You pick that role while signing in from the AWS Console.
- **Claude Models on Google Cloud (Anthropic managed):** you need `roles/claude.admin` on the Google Cloud project whose Claude organization is applying. This role lets you open the Console from Google Cloud.

On both platforms, you additionally need the Organization Admin role in each Claude organization that your company has already linked in the Verification Portal, Anthropic's site for program applications.